A project in Claude Cowork keeps instructions, memory, and scheduled runs attached to ongoing work. It suits a task that recurs, such as repurposing content after every webinar. In that case the project is created from the parent Webinars folder, the one that contains individual webinar folders such as `apr-platform-overview`.